# Decision guide: does an admin need to act before you use Claude Code channels?

Channels let an MCP server push chat messages, CI results, or alerts into a running Claude Code session. They are in research preview, need Anthropic authentication through claude.ai or a Console API key, and are not available on Amazon Bedrock, Google Cloud's Agent Platform, or Microsoft Foundry. Whether you can start right away depends on how you sign in and on a managed setting named `channelsEnabled`.

| How you sign in | Default | What has to happen first |
| :- | :- | :- |
| Pro, Max, or Ultra plan | Available | Nothing; `channelsEnabled` isn't needed |
| claude.ai Team or Enterprise | Blocked | An Owner enables channels |
| Console API key, no managed settings deployed | Permitted | Nothing |
| Console API key, managed settings deployed | Blocked | `channelsEnabled` gets set |

If your row is blocked, the organization has two ways to open it. One is the claude.ai page **Organization settings > Claude Code > Channels**, which only the Owner role can use. The other is setting `channelsEnabled` to `true` in managed settings.

Availability doesn't start a channel in any of the four rows. A channel stays idle until a user opts it in for that session with `--channels`, and an entry in `.mcp.json` does not substitute for the flag. With the Discord plugin installed, the launch command is:

```bash
claude --channels plugin:discord@claude-plugins-official
```

Several plugins can follow `--channels`, separated by spaces.